A runbook at a farm-equipment rental company covers giving another Claude workspace access to the company's encryption key, which only approved workspaces may use. It has two steps: connect the key to the workspace, then ask the AWS administrator to update the approved list.

The steps are in the wrong order. When an AWS KMS key in Anthropic's customer-managed encryption key (CMEK) setup is limited to specific workspaces, an unlisted workspace can't use it. The workspace's compartment ID, the value that names it in the policy, has to be added before the key is attached. The corrected runbook reads:

1. Get the workspace's compartment ID, which the Get Workspace endpoint returns as `compartment_id`.
2. Add it to the `kms:EncryptionContext:anthropic:compartment_uuid` array in the `AllowAnthropicCMEKCrypto` statement and save the key policy.
3. Attach the key to the workspace.

A brand-new workspace is therefore created without the key.